**Q: Our CI runner has `AWS_BEARER_TOKEN_BEDROCK` left over from an experiment, and it also gets fresh AWS keys on every job. Harmless, right?**

It matters, because the leftover token is the one that gets used. An Anthropic SDK client for Claude in Amazon Bedrock (the `bedrock-mantle` endpoint) chooses credentials in this sequence:

1. Credentials you pass when creating the client.
2. The `AWS_BEARER_TOKEN_BEDROCK` environment variable, which holds a bearer token (an Amazon Bedrock API key, in AWS terms).
3. The client's AWS credential chain, which includes `AWS_ACCESS_KEY_ID`, `AWS_SECRET_ACCESS_KEY` and `AWS_SESSION_TOKEN`.

With both kinds set in the environment, the bearer token outranks your fresh keys. Remove the token variable from the runner, or pass the credentials you want at client creation.